**Thinking blocks in the Claude Rust SDK, from request to replay**

Extended thinking shows up at three points in a Rust program built on the Claude API's `anthropic` crate (a beta SDK; minor releases can change the interface).

**Requesting it.** Adaptive thinking is configured with the `thinking` setter, and `ThinkingDisplayMode::Summarized` asks for summarized output. The accepted settings depend on the model.

**Reading it.** Thinking arrives as its own content block, next to the text blocks. The match must end in a wildcard arm, since new `ContentBlock` variants can be added by the API.

```rust
use anthropic::types::messages::{ContentBlock, ThinkingConfigAdaptive, ThinkingDisplayMode};

let params = params
    .thinking(ThinkingConfigAdaptive::new().display(ThinkingDisplayMode::Summarized));
let message = client.messages().create(params).await?;
for block in &message.content {
    match block {
        ContentBlock::Thinking(block) => println!("Thought: {}", block.thinking),
        ContentBlock::Text(block) => println!("Said: {}", block.text),
        _ => {}
    }
}
```

**Replaying it after a fallback.** Server-side refusal fallbacks, a beta feature, let another model take over when the first one refuses. They are enabled on the beta params type:

```rust
use anthropic::types::beta::messages::{BetaFallbacksParam, BetaMessageParam, MessageCreateParams};

let params = MessageCreateParams::new("claude-opus-5-6", [BetaMessageParam::user("Hello")], 16000)
    .add_beta("server-side-fallback-2026-07-01")
    .fallbacks(BetaFallbacksParam::Default);
let message = client.beta().messages().create(params).await?;
```

A reply of this kind can mix output from two models, divided by a block whose `kind()` is `"fallback"`. Thinking that precedes this block belongs to the refusing model, and so do tool calls in that position. Both must be taken out of `message.content` before `add_message()` appends the reply to the conversation, and before `tool_uses()` is called. The dividing `fallback` block is not removed.